`job/cma-server-environment-default` is the Kubernetes Job whose log you read after installing the self-hosted Claude Managed Agents server. Installing the chart creates the environment `default` and saves its key in the Secret `cma-environment` in the namespace `cma`. The Job's log is then a single line beginning `filled Secret cma/cma-environment`.

```bash
helm install cma-server kubernetes/server/chart --namespace cma-server -f cma-server-values.yaml --wait
kubectl -n cma-server logs job/cma-server-environment-default
```